An older refresh token stops being usable once the same user signs in again with offline access through Sign in with Claude (beta), since that sign-in ends the earlier tokens. For this reason an OAuth app requesting only sign-in scopes keeps the newest refresh token per user and no others. The underlying record survives: it retains its ID and adopts the scopes of the new sign-in. A repeat sign-in that lacks offline access alters nothing, tokens included. The record in question is the user's sign-in connection, the lasting link between app and Claude account.